**An open comment or a space can stop a skill from loading**

An HTML comment left unclosed near the top of `REVIEW.md` prevents a skill line further down from being included in reviews by Code Review in Claude Code. The same goes for an unclosed `<pre>`, `<script>`, `<style>`, or `<textarea>` block, or for wrapping the line in a code fence. A folder named `api review` fails more quietly: the space leaves the line as literal text with no skipped-include report. Renaming the folder gives a valid skill line, `@.claude/skills/api-review/SKILL.md`.